The Orion plugin for Claude lists 19 tools, divided between the two Orion systems that it connects. Nine carry the prefix `orion_connect_` and belong to Orion Connect, the portfolio accounting solution; `orion_connect_list_reports` is one of them. The other ten carry the prefix `redtail_` and belong to Redtail, Orion's CRM; `redtail_get_contact` is an example.